A person who needs a spreadsheet whose formulas actually calculate, a written document, or a deck to open in PowerPoint can ask Claude directly, for example, "Turn this analysis into a 10-slide deck I can present on Monday." The result comes back as a finished file to download or revise further with Claude. For a chart, diagram, or interactive visual, Claude builds it inside the conversation. Both abilities are part of the new Claude experience, which combines chat and Claude Cowork with no mode to choose.